**Q: I assumed the idea behind Quillit was to have Claude take over the whole analysis so researchers don't need to dig into their data anymore. Is that how the company describes it?**

A: No, the stated vision keeps researchers working with their data. Jason Deniega, Product Manager at Quillit, explained it in Anthropic's case study this way: "Our vision is to simplify and accelerate research: to eliminate the time-consuming parts, so our clients can focus on finding nuances in their data." In his description, Quillit, Civicom's Claude-based product for qualitative market researchers, removes the slow tasks, and the clients spend their attention on finding the nuances.